**Did the job get too big, or is it broken?**

A public library has an agent write subject tags for a huge photo collection. When a job fails, the developer wants to know whether it exceeded a cap or had a bug, and he currently searches the message text for "limit."

Claude Managed Agents (beta) gives a structured answer. The job is a workflow run, one execution of a program that the agent wrote to run many agents, and an `error` result on `workflow_run.status_ended` has an error `type`:

| `type` | Cause |
| --- | --- |
| `timeout_error` | The run reached its lifetime limit. |
| `thread_limit_error` | It went over the limit on agents that a workflow starts. |
| `unknown_error` | It went over another server limit on workflows, or the server couldn't continue it. |
| `program_error` | The workflow's code failed, it broke a rule that isn't a limit, or a failed thread was allowed to end the run. |

`unknown_error` alone doesn't prove that a limit was hit.